**Is revoking Anthropic's access to our CMEK key an instant kill switch?**

It isn't instant. With customer-managed encryption keys (CMEK) in Claude, disabling the key or removing (revoking) Anthropic's access to it can take up to 1 hour to apply. Requests in flight during that hour might still succeed, so a successful response shortly after the change doesn't mean the change failed.

Once it applies, requests fail. Within about an hour of your disabling the key, Anthropic can no longer decrypt the data that the key protects.

The action is reversible: re-enable the key or restore access. Requests that failed in the meantime aren't retried, though, and retention periods aren't paused while the key is disabled.